**Shaping output from the `ant` CLI**

Anthropic's `ant` command-line tool exposes Claude API resources as shell subcommands, and it can trim a response before printing it. The `--transform` flag takes a GJSON path, a small query language for picking fields out of JSON.

What the path runs against depends on the command. On list endpoints, `ant` applies it to each item in turn, so the path is written as if only one object existed. The surrounding response envelope is not the target. The one exception is `--format raw`, where the path applies to the whole page. This command prints three fields for every agent in the beta Managed Agents API:

```sh
ant beta:agents list --transform '{id,name,model}' --format jsonl
```

Scripts often need one value instead of an object. A transformed string normally keeps its quotes, which is awkward in a shell variable. Adding `-r`, short for `--raw-output`, prints strings unquoted in the manner of jq:

```sh
AGENT_ID=$(ant beta:agents create --name "My Agent" --model '{id: claude-sonnet-5-6}' \
  --transform id -r)
```

That command also shows the two kinds of input flag. A scalar request field such as the name maps directly to a flag. A structured field such as the model accepts relaxed YAML, in which keys need no quotes, or strict JSON. The value `'{id: claude-sonnet-5-6}'` could equally be written `'{"id": "claude-sonnet-5-6"}'`.